After Sofia edited her team's Claude Code plugin catalog, a plugin called `deploy-tools` stopped loading with the message `Plugin deploy-tools has conflicting manifests`. She had set `strict: false` in its listing, expecting looser rules, and added a `themes` field.

For a plugin that has its own `plugin.json` manifest, `strict: false` in the marketplace entry has the opposite effect. Declaring any of `commands`, `agents`, `skills`, `hooks`, `outputStyles`, or `themes` in the entry is then a conflict, and the plugin fails to load with `Plugin <name> has conflicting manifests`.

Sofia has two fixes. She can remove those component fields from the entry. Or she can leave `strict` unset or set it to `true`, the default, so that Claude Code loads the manifest and appends the entry's `themes` to it.